`Anthropic\GoogleCloud\Client` (PHP) and `Anthropic::GoogleCloudClient` (Ruby) are the SDK clients for Claude Models on Google Cloud (Anthropic managed) in those two languages. Both are in beta. Each install command adds a Google auth package next to the Anthropic SDK.

PHP:

```bash
composer require anthropic-ai/sdk google/auth
```

Ruby:

```bash
gem install anthropic googleauth
```